A coding agent that fixes failing tests starts every step with a large fixed set of instructions, then piles up tool calls and results. Its author wants the costly instructions reused even when something later in the history changes, and also wants the history cached.

The robust prompt caching setup for agent loops on the Claude API combines two breakpoints, the points where a cached prefix ends:

```json
{
  "cache_control": {"type": "ephemeral"},
  "system": [
    {"type": "text", "text": "<static instructions>", "cache_control": {"type": "ephemeral"}}
  ],
  "messages": [...]
}
```

The explicit marker on the last block of the static system prefix gives the expensive shared part a guaranteed read point that survives whatever happens later in `messages`. The top-level field turns on automatic caching, which follows the growing conversation tail. That second half applies only on models and platforms where automatic caching is available.